A freelance journalist wants to reach the head of a design software company but does not know the person's name. He types `/apollo:enrich-lead CEO of Figma`, using the enrich-lead skill from the Apollo plugin for Claude Code and Cowork.

This input is ambiguous, because it names a role at a company rather than a person. For such cases the skill tells Claude to search first. Claude calls `mcp__claude_ai_Apollo_MCP__apollo_mixed_people_api_search`, Apollo's people search tool, with relevant title and domain filters to identify who the person is. Only after that does Claude proceed to enrichment, the step that looks up the person's contact details.

In the journalist's case, the title filter comes from "CEO" and the domain filter from the company, Figma.